The "Project Tracker" is an artifact that the Claude Code team created and shared in October, according to Kevin Martin's article of December 16, 2026. It held the team's overarching goals, milestones, owners and rules. On the same day the team asked Claude for a second artifact, a meeting brief to prepare for the project's first phase. At the time of writing the team had not opened the brief since the meeting, but it continued to update and reference the tracker, which Martin calls "a living source of truth."